Each time a pottery studio's kiln-scheduling agent opens a new conversation, it knows nothing of the previous one. Tariq concludes that finished conversations vanish on their own, and he leaves cleanup off his task list.

He has mixed up two things. In Claude Managed Agents, a session starts with fresh context by default, and the state that the agent built up is gone when the session ends. The stored record is a separate matter. Sessions are stateful resources, so a session's transcript persists until the developer deletes it.

Two tasks follow for Tariq. If he doesn't want old transcripts kept, he has to delete them himself. If he wants the agent to recall firing schedules in later sessions, he attaches a memory store, the beta feature that carries information across sessions.